The Gong connector in Claude Tag can be verified with a single question. Open a new thread in a channel where the connector is on and send:

```text
@Claude what can you access from this channel?
```

Claude replies with a list of what it can access, and Gong shows up in that list once the connector is live.